**Q: Which resource deserves a monitoring alert first on a Docker Compose install of self-hosted Claude Managed Agents? I'm building our dashboards.**

A: Put an alert on the disk that holds the database. Each session stores its files in its own volume, and on Docker Compose those volumes share the database's disk. They have no size limit, so the files that agents write can grow until the disk is full, and a full disk stops the database. Watching that disk is the operator's job, and so is freeing space when it runs low. When the alert fires, `docker system df -v` shows each volume's size. Don't use `docker volume prune --all` to recover space, because it deletes the files of live sessions that are between turns.